Up to 24 hours of continued service is what a workspace gets when its own Amazon S3 bucket stops accepting Sealed Safety Data from Anthropic. Beyond that window, requests to the workspace might be turned away. Meanwhile the data isn't rerouted to Anthropic-managed storage: Anthropic keeps attempting the writes, but those attempts stop after a limited time. This window is the grace period for customer-owned storage in Enterprise Frontier Safeguards (EFS), which is in beta.